"Should we just pay for the strongest model from day one?" asks the owner of a startup that checks home-renovation plans against local building codes.

For most workloads, Claude Opus 5.6 (`claude-opus-5-6`) is the place to start. The team writes evals, meaning a fixed set of real plans with known correct findings, and scores the model on them. If results disappoint, they raise effort, the setting for how hard the model works, above Claude Opus 5.6's default of `medium` and run the evals again.

Only when scores at higher effort still fall short does Claude Fable 5.2 (`claude-fable-5-2`) make sense. It is Anthropic's most capable model open to all customers, built for demanding reasoning and long-horizon agentic work. It costs $8 input and $40 output per million tokens, against $4 / $20 for Claude Opus 5.6.